**Running a background monitor from a Claude Code plugin**

Plugin authors who wanted a background monitor to arm automatically received support for it in Claude Code 2.1.105, released on April 13, 2026. Auto-arming happened at session start or on skill invoke. The declaration went at the top level of the plugin manifest, under a key named `monitors`.